Suppose most of a company's support tickets arrive in English and a smaller share come in Spanish and German. If Claude routes that queue, the team should measure accuracy separately by language and aim to keep the Spanish and German results from falling more than 5–10 percent below the primary language. The success criterion covering this comparison is multilingual handling.